Retention, activation and DAU/WAU/MAU belong in `growth.md`, while feature usage, events and sessions belong in `product.md`. Accounts, authentication and user attributes go in `users.md`, and billing, subscriptions, ARR and transactions go in `revenue.md`. This mapping of topics to reference files is suggested alongside the Domain Reference File Template in the data-context-extractor skill, which is part of Anthropic's Data Analyst plugin.